The `_restored` suffix marks the database that a self-hosted Claude Managed Agents backup is loaded into. It's a second database, separate from the one the deployment currently uses, and that separation means a failed load can't harm the current data. On Kubernetes the name is `<database>_restored`, and on Docker Compose it's `${POSTGRES_DB}_restored`. Before loading, stop your clients along with any workers that you started yourself.